**Reddit MCP Buddy: an introduction**

Reddit MCP Buddy is a plugin listed in the Claude marketplace on claude.com. It lets a person browse Reddit directly in Claude Desktop, where they can search posts, analyze users and explore communities. The listing says that the plugin "brings the entire Reddit ecosystem to Claude Desktop with zero configuration required."

Setup is a central claim of the listing. No API keys are needed, and the plugin is described as working instantly in anonymous mode. It is also cross-platform, running on Windows, macOS and Linux.

Two of the plugin's features concern finding content. The first is browsing: a user can open any subreddit, meaning an individual Reddit community, and order its posts with one of four sorting options, which are hot, new, top and rising. The second is search, which covers Reddit content across all communities instead of a single one.

The plugin provides five tools:

- `browse_subreddit`
- `search_reddit`
- `get_post_details`
- `user_analysis`
- `reddit_explain`

The first two names in that list correspond to the browsing and search features described above. The remaining three names refer to posts, users and explanations of Reddit itself.